**Q: One of my ten-turn Claude API test chats shows dropped-thinking entries on eight separate responses. So my harness has eight bugs in that chat?**

It may have only one. Preserved thinking, on models such as Claude Fable 5.2, ties each thinking block to the conversation that came before it, and editing an earlier turn invalidates the blocks after the edit. With `drop_block` mode set, the API drops those blocks and lists them in `input_transformations`. Take a ten-turn conversation with a single edit at turn 3: it shows entries on eight responses, yet it has one break, because the stale reasoning is replayed and fails again each time. Per-request counting inflates the damage. Ask whether the conversation broke, and at which turn.